**Q: I'm building my own meeting window with the Zoom Meeting SDK on Windows. Which object draws a shared screen, and how do I set it up before anyone shares?**

Use an `ICustomizedShareRender`. The Custom UI video rendering example in the partner-built Zoom plugin of the anthropics/knowledge-work-plugins repository creates it from the Custom UI manager, `pCustomUIMgr`, passing your Win32 window and its client rectangle. The example then attaches an event listener with `SetEvent` and calls `Hide()`, so the render stays invisible until someone shares.

```cpp
ICustomizedShareRender* pShareRender = nullptr;
RECT rc;
::GetClientRect(hMyWindow, &rc);
pCustomUIMgr->CreateShareRender(&pShareRender, hMyWindow, rc);
pShareRender->SetEvent(&myShareEventListener);
pShareRender->Hide();
```

Here `hMyWindow` is the window that your app created, and `myShareEventListener` is your share render listener.